**Q: Can I over-allocate a bit in Claude for government? Not every organization fills its seats, so I figured I could give out more than we purchased.**

You can't. The **Seats** page in the tenant admin portal rejects a save when the organizations on a billing account would, added together, hold more seats than the account's pool has for a seat tier. The check is on seats the organizations hold. As an illustration, with a pool of 100 seats on a tier and one organization holding 60, the others can hold at most 40 between them. To make room, reduce another organization's allocation on that account, or ask Anthropic for more seats in the pool.